**To be helpful, my provisioning script runs `mkdir` for `/mnt/memory/user-preferences/` before the worker starts. Now my self-hosted Managed Agents worker refuses work items for sessions that attach the "User Preferences" store. What did I break?**

The pre-created directory is the cause. On a self-hosted Claude Managed Agents host, the SDK worker (`EnvironmentWorker`) owns each memory store's directory for its whole life: it creates the directory when a session starts and removes it when the session ends. If anything already exists at that path, the worker refuses the work item. Drop the per-store `mkdir` from your script and remove the directory it made. Provisioning should prepare only the parent, `/mnt/memory`.